**Thinking blocks persist across turns on Claude Opus 5.6**

Thinking blocks that came from previous turns of a conversation stay in context on Claude Opus 5.6, and they count as input tokens. Claude Opus 4.1 behaves differently: it strips those blocks. Messages API code that migrates from Claude Opus 4.1 should therefore treat earlier thinking as part of each request's input when it works out token use.